A conference organizer has a sign-up form that grew untidy. Two questions are obsolete, the page about meals comes too early, and several pieces need to be added or shifted. She asks whether the form plugin she is considering for Claude has anything for rearranging and trimming.

The Tally plugin in the Claude marketplace lists tools, meaning named operations, for this kind of editing. Five have names about blocks:

```
create_blocks
configure_blocks
list_blocks
move_blocks
remove_blocks
```

Four more have names about pages and questions:

```
remove_pages
reposition_pages
remove_questions
reposition_questions
```

Judging by the names, her obsolete questions point to `remove_questions` and the misplaced meals page to `reposition_pages`, while `create_blocks` and `move_blocks` fit the additions and shifts. These nine are part of the 24 tools on the Tally listing.